**Decision Guide: Choosing a `marketplace_app` Scope in Zoom**

Zoom's classic OAuth scopes include a family named `marketplace_app`, which grants access to the APIs for Zoom marketplace apps. The questions below follow the classic-scopes reference in the Zoom plugin of anthropics/knowledge-work-plugins.

**Does the integration need the List apps or Get an app's user requests API?** Choose `marketplace_app:read:admin`, described as "View marketplace app information for the account". It includes the five APIs of the plain `marketplace_app:read` scope and adds those two.

**Does it only create, delete or update apps?** `marketplace_app:write`, described as "Edit marketplace app", fits this case. It has three APIs: Create apps, Deletes an app, and Update an app by manifest.

**Does it also handle requests, approvals or subscriptions?** Those operations sit under `marketplace_app:write:admin`, described as "View and Manage marketplace app information for the account". This scope repeats the three create, delete and update-by-manifest APIs and adds five others:

- Enable or disable user app subscription
- Update app pre approval setting
- Add app allow requests for users
- Update app's request status
- Generate Zoom App Deeplink

**Does it work with sub accounts?** `marketplace_app:master` is for viewing and managing sub accounts' marketplace app info. Its description is broad, yet a single API is associated with it: Create apps. Deleting an app and updating one by manifest do not appear in its list.

Create apps is therefore listed under three scopes in this family: `marketplace_app:write`, `marketplace_app:write:admin` and `marketplace_app:master`. Generate Zoom App Deeplink appears under only one of them, `marketplace_app:write:admin`.